**What does having "Anthropic Human Review" on actually permit?**

*We haven't adopted EFS. A teammate says it means any Anthropic engineer can browse our requests.*

Your teammate's version is too broad. When a workspace is on Anthropic-managed storage and Anthropic Human Review is on, a small, specialized team at Anthropic can review what automated safety monitoring finds. The automated check itself runs without any person seeing your content.

Both conditions matter. A workspace on Enterprise Frontier Safeguards (EFS, in beta) uses storage that you own, and Anthropic Human Review is always off there. On Claude Platform, a workspace that stays on Anthropic-managed storage can also turn Anthropic Human Review off. A change to that setting takes up to 2 hours to apply.